Writing a prompt prefix to the cache without having Claude produce any reply takes a single request setting. The Claude Messages API will read the prompt into the model, store a cache entry wherever a `cache_control` breakpoint appears, and respond at once with no generated output. In that response `content` is an empty array, `stop_reason` is `"max_tokens"`, and `usage` is filled in completely. The setting that triggers this cache pre-warming behavior is `max_tokens: 0`.